Sam, a site reliability engineer, wrote a Claude Code mod that reacts when Claude runs shell commands. So far he has tested it by asking Claude to run commands in a live session and watching what happens.

A TypeScript test run with `claude plugin test` replaces that routine. The test's `$` acts as Claude Code, and `$.tool.call` fires the `tool.call` event through the mod's hooks. He passes the tool's name and its arguments as fields of one object. No tool runs in a test, so he first registers a stub with `on`, a function that answers in Claude Code's place and returns `{ result }`:

```typescript
import { test } from 'claude-code/testing'

test('the mod sees a Bash call', async ($, on) => {
  on('tool.call', () => ({ result: 'ok' }))
  await $.tool.call({ tool: 'Bash', command: 'ls' })
})
```

The call goes through his `tool.call` hook, and the `ls` command never executes.